# Three Custom Tools at PayPal, Compared

The PayPal customer case study on claude.com describes three purpose-built tools, each serving a different group of employees: a custom MCP server, a sales plugin, and an analytics platform called AMOS, short for Account Management Operating System.

| | Custom MCP server | Custom-built plugin | AMOS |
|---|---|---|---|
| Team | Product | Sales | Account management |
| Purpose | Data queries and retrieval | Pipeline management and account risk review | Portfolio insights, merchant health diagnostics, pipeline intelligence |
| Reported result | Less reliance on engineering and data analysts | 45 minutes saved per user per week on average | Report prep time cut to 5–10 minutes |

**The MCP server.** PayPal's product team built this server itself. According to the case study, teams in the product organization could self-serve their product analysis and dashboard creation through Claude.

**The sales plugin.** Of the three tools, only this one has a stated start date: PayPal's sales team has used it since August 2025. It was built specifically for managing the pipeline and reviewing account risk.

**AMOS.** This AI-powered analytics platform is built on Claude and gives account managers conversational access to live data in place of manual dashboarding. Insights arrive in minutes instead of days. The case study also reported that AMOS surfaced merchant growth signals each week, some of them previously undetected, and that account managers were freed to spend more time with merchants.

Dashboards appear twice in this comparison with different outcomes. Product teams create them on their own through Claude, while for account management teams AMOS replaces manual dashboarding.